**`Ctrl+O` after a WebFetch message in Claude Code**

Pressing `Ctrl+O` in the terminal displays the full result that Claude received when WebFetch, Claude Code's tool for fetching web pages, shows one of these messages:

- `The site refused Claude's visit`
- `The site's rules don't let Claude read this page`
- `The site says this page doesn't exist`
- `The site may be down, or Claude can't read this page's format`
- `Too many requests right now`
- `Something went wrong on our side, not on the site's`